# Decision guide: which field tells you who received a role, and why

The Claude Compliance API feed (`GET /v1/compliance/activities`) describes the grantee of a role on a resource in the same way on `role_assignment_granted` and `role_assignment_revoked` activities. Start from `target_type`, because it determines how the other two grantee fields should be read.

| `target_type` (examples) | Grantee | `target_id` holds | `target_email` |
|---|---|---|---|
| "organization_member" | A member | User ID | Absent or null |
| "group" | A group | Group ID | Absent or null |
| "account" | An account outside the organization | User ID | Email address |
| "email" | An invitee identified by address | Opaque "email:" key when known only by address | Email address |

A fifth value, "organization", marks an organization-wide grant, and its `target_id` is the organization ID.

**To show an outside person's address,** use `target_email`. The "email:" key is opaque and should not be parsed for one.

**To separate members from outsiders,** use `target_type`, since both kinds have a user ID in `target_id`.

**To learn why the grant happened,** use `basis`, which exists on grants only and is filled when the role was given automatically rather than shared by someone. For a project holding a meeting's Claude Meetings notes, "meeting_invitee" marks a person invited to the meeting, "meeting_owner" marks the member for whom the project was created, and "meeting_sender" marks the member whose request or Auto-join setting created it for someone else. The value "desktop_project_move" marks the owner of a local project that Claude Desktop moved to their Claude account as a private project.

Direct shares and owners of other new projects have no `basis`. Neither do automatic grants recorded before September 2026, when the field arrived, or moves recorded before November 2026, when that value did.